# Go/No-Go Memo: Adopting the Claude Files API for a Course Assistant

**Proposal.** A TypeScript study assistant answers student questions about a course syllabus (a PDF) and a set of lecture notes (a text document). The same two files accompany many Messages API requests during a term. The team proposes storing them with the Claude Files API.

**Gate 1: Does the feature match the need?** It does. The Files API exists for this pattern: each file is uploaded one time, and subsequent requests point to it with a `file_id` in a content block, so nothing is re-uploaded across calls.

**Gate 2: Is it offered where the service runs?** The Files API is unavailable on Amazon Bedrock and on Google Vertex AI. A service that reaches Claude through either of those platforms stops at this gate. The assistant uses neither, so it passes.

**Gate 3: Is the toolchain ready?** The API is out of beta and is reached through `client.files` on an `Anthropic` client, with no beta header. That path requires `@anthropic-ai/sdk` 0.119.0 or later, so the dependency is raised to at least that version before work starts.

**Gate 4: Can both file kinds share one code path?** They can. A PDF and a text document are each sent as a `document` content block whose `source` refers to the uploaded file, where `uploaded` is the result of `client.files.upload`:

```typescript
{ type: "document", source: { type: "file", file_id: uploaded.id } }
```

**Gate 5: What does it cost?** Upload, list and delete operations carry no charge. File content that a message uses is billed as input tokens, so the budget follows the student questions that include a file.

**Decision.** Go, conditional on the SDK upgrade.